**Briefing: the Sumo Logic plugin for Claude Code**

The Claude plugin marketplace carries a plugin named Sumo Logic, listed at claude.com/marketplace/plugins/sumologic-mcp. Its listing is marked "Anthropic verified" and opens its description with the line "Sumo Logic observability for Claude Code."

*Purpose.* The plugin brings Sumo Logic observability to Claude Code. The listing spells out what observability covers here by naming five kinds of work.

*Mechanism.* All five kinds of work are carried out using the Sumo Logic MCP server, where MCP stands for Model Context Protocol. The address of the marketplace page reflects this, since it ends in `sumologic-mcp`.

*Capabilities.* According to its marketplace listing, the plugin lets Claude Code do the following:

- It investigates logs.
- It analyzes incidents.
- It checks alerts.
- It reviews security insights.
- It manages dashboards.

Four of these tasks are described with verbs of examination: investigate, analyze, check and review. The fifth, which concerns dashboards, is described with the verb manage.

*Names to keep apart.* Sumo Logic is the plugin's displayed name, and `sumologic-mcp` is the identifier in its marketplace address. The Sumo Logic MCP server is the component that the plugin uses, and Claude Code is the product that the plugin is listed for.